Priya launches many identical reviewers at once across a large codebase with a Claude Code workflow. One begins immediately while the rest pause briefly, and she suspects a bug.

The pause is deliberate. In a workflow fan-out of same-prefix agents, meaning agents whose requests start with the same content, Claude Code holds all but the first for up to 5 seconds by default. The delay lets the first agent cache the shared prefix, so the first requests of the remaining agents can read it from the prompt cache. Tokens read from cache are billed at the model's cached token rate, which is below the standard input rate.